**Data for a Claude Code productivity dashboard**

Building a custom dashboard or analyzing developer productivity calls for usage figures about Claude Code users. The Claude API supplies them as daily aggregated usage metrics, so the figures arrive rolled up per day. They are fetched with a `GET` request on the beta Organization path shown here, an operation that Anthropic's reference calls Get Claude Code Usage Report.

```
GET /v1/organizations/usage_report/claude_code
```